**Q: What does using an MCP prompt look like from the user's side? Is it like a slash command?**

It can be. The Claude Academy course Introduction to Model Context Protocol (MCP) builds an example in which a server prompt called `format` appears as a command. The user types `/` to bring up the available commands, chooses `format`, and gives a document ID, so the full input takes this form:

```
/format doc_id
```

Claude then follows the pre-built prompt that the server author wrote: it reads the document and reformats it. What comes back is clean markdown with proper headers, lists and formatting. The user only names the command and the document, and the detailed instructions come from the server.